Claude Mythos 5.1, Claude Fable 5.2, Claude Opus 5.6, Claude Sonnet 5.6 and Claude Haiku 5.5 share three specifications. Each has a context window of 1M tokens, a max output of 128K tokens on the synchronous Messages API, and adaptive thinking, in which the model decides how much to think. The first four list adaptive thinking as always on. Claude Haiku 5.5 lists it as adaptive without that label.